A blank line marks the boundary between one event and the next when a Claude API stream is read over raw HTTP without an SDK. Within each event, the type appears after `event:` and the JSON payload appears after `data:`. A hand-written client therefore splits on blank lines and parses the `data:` value as JSON.

```
event: content_block_delta
data: {"type":"content_block_delta","index":0,"delta":{"type":"text_delta","text":"Hello"}}

event: content_block_stop
data: {"type":"content_block_stop","index":0}
```

This format is called Server-Sent Events (SSE).